**sec-default's conditional pins on cloud and home variables**

In Claude Code, `sec-default` pins some variables against a person's plugin only under conditions. A cloud's own names (AWS, Google, Azure), including the home variables that cloud's sign-in is found by, are pinned only while one of that cloud's provider switches is on or cannot be read; see `hooks/policy/cloud-variables.ts`. The home variables by which an Anthropic profile is found are pinned only while `ANTHROPIC_BASE_URL` is set or cannot be read. Pinned means the plugin is refused a write or unset.